**What actually is Claude Managed Agents? Is it a library I run myself?**

Claude Managed Agents is a hosted runtime from Anthropic, built for agents that keep state and use tools. The setup happens once: you define an agent and a sandboxed environment for it to work in. After that you run the two in sessions. A session carries three things forward from one turn to the next, namely the files, the state of the tools and the conversation itself. An agent that wrote a file in an earlier turn of a session can therefore still work with that file when the next message arrives in the same session.